**Who grants self-hosted Claude Managed Agents**

Self-hosted Claude Managed Agents, including the download of its release archive, is gated by access that you request from your Anthropic account team. Access may already exist for a Claude Console organization you belong to. In that case, sign in to the Claude Console at platform.claude.com and switch to the organization that has access. The release archive is a prerequisite for starting the Docker Compose stack.